# Making Changes in Thinking Visible

Science lessons built by Anthropic's `k12-lesson-plan-creation` skill ask students to show how their explanations change, and models carry much of that record.

In grades 3–5, the skill's science reference requires mechanistic models, which depict how and why something happens rather than just naming its parts. The Model Update phase has students add to or revise their model so that it includes the day's new understanding. A labeled diagram that a student could have produced before the lesson began does not count as a revision.

By grades 6–8, revision is cumulative. Students rework an individual model, the class consensus model, or both, asking what the model now explains that it couldn't before and what it still does not explain. When the unit ends, the class consensus model should visibly show how understanding progressed across lessons.

Discussion in grades 6–8 supplies the evidence for such changes. During the Argumentation Discussion, students defend claims by citing specific data points, not just patterns, while the teacher pushes explicitly toward the crosscutting concept. Evidence has to come from the investigation, because "I already knew that" is not scientific evidence. If the teacher is confirmed to use the OpenSciEd curriculum, the class consensus model or tracking board is updated as part of this discussion.

Each grades 6–8 lesson also creates a before-and-after comparison. At the Launch Phenomenon, a specific, complex observable event is tied to the unit driving question and storyline, and students write a brief initial explanation before investigating. In the closing Formative Check they set that quick-write beside their revised explanation and state what changed in their thinking and what specific evidence caused the change.